An in-house lawyer at a restaurant chain learns that the company may be acquired. The chain rents forty locations, and the deal team wants to know which landlords must approve the transaction before it can go ahead.

CREparser Lease Abstraction, a connector that can be added to Claude from the Claude marketplace, runs what its listing calls consent sweeps across a portfolio of leases. A consent sweep identifies which leases need the landlord's consent for an asset sale, merger or change of control, and it gives the clauses that decide it. For the lawyer, the sweep covers the whole set of leases and shows which ones require consent for those three kinds of transaction. Since the deciding clauses come with the result, she can read the lease language behind each one. The connector lists consent_validate and consent_show among its tools.